**`PATH` for a Claude Desktop on 3P credential helper**

The `PATH` given to a credential helper, the executable that prints the inference token for Claude Desktop on 3P, goes beyond the app's launch environment. It also includes the user's login-shell `PATH` and standard install locations. A script can therefore call tools like `aws` or `gcloud` by name, even if the app was opened from the Dock or Finder and not from a terminal.